**The task ID in MCP Tasks**

In MCP Tasks, the Model Context Protocol extension for long-running operations, the task ID (`taskId`) is a durable handle to the work that a server is carrying out. It gives crash resilience: a client that disconnects or restarts can resume polling with the same ID. Because task IDs survive disconnects, MCP Tasks fits mobile clients, intermittent networks and other environments in which connections drop.